For a town hall, a city planner must show three things: how many riders a bus route gained, how the street looked before and after a redesign, and which construction phases come next. All three sit in paragraphs now.

Each has a matching form among the data display ideas in the pptx skill, part of Anthropic's anthropics/skills repository of instructions for Claude. The ridership figure suits a large stat callout, a big number set at 60-72pt with a small label below it. The redesign suits comparison columns, which the skill suggests for before/after views, pros and cons, or side-by-side options. The construction phases suit a timeline or process flow, drawn with numbered steps and arrows.